Ignored web search tools are a typical sign that Claude Opus 4.8, which tends to prefer reasoning to tool calls, needs clearer direction. A developer in that position can write out the reason the tools should be used and the way to use them. More generally, stating when and how each tool applies gets more calls. Such explicit tool instructions in the prompt are an option in addition to raising the effort parameter, which tunes intelligence versus token spend.